"Communicating clearly," the system prompt text Anthropic offers for self-contained final reports from Claude Fable 5.2, comes with a preparatory step. First go through the writing style rules already in your prompt and delete the ones that no longer serve a purpose, then add the new text. The order matters because Claude Fable 5.2 sticks closely to style rules. A strict cap left in place, such as "one instruction per sentence, in 20 words or fewer," can make the resulting prose choppy.